**The structure of a Zoom Meeting SDK integration in Unreal**

The partner-built Zoom plugin for Claude, kept in the anthropics/knowledge-work-plugins repository on GitHub, helps with planning, building and debugging Zoom integrations. Its Meeting SDK skill includes an Unreal architecture page, which describes an integration in two ways: as a stack of layers and as a flow of calls.

The layer model has four parts. First is the Unreal game/app layer, made up of C++ and Blueprint graphs. Next comes the Unreal wrapper layer, whose job is method adaptation for Blueprint and C++. The third part is the core Meeting SDK layer, which sets the native behavior baseline. A backend signature/token service completes the list.

The reference flow shows the order in which a call travels. It begins in Unreal Gameplay/UI and passes to the Unreal Wrapper. From the wrapper it moves to the Meeting SDK Core, and from the core it reaches Zoom services.

Each of those four stages is paired with a signal. Player actions are an input, feeding Unreal Gameplay/UI. The other three signals are outputs: the Unreal Wrapper produces wrapper events, the Meeting SDK Core produces native callbacks, and Zoom services produce meeting state.

Although both descriptions have four entries, their last entries differ. The layer model ends with the backend signature/token service, while the reference flow ends with Zoom services. The first three entries line up in the same order in both: the Unreal game code and UI, then the wrapper, then the core SDK.